Listing, getting, updating, attaching, and detaching are the actions available to code that manages the sets of access Claude uses in Slack. Each set is a Claude Tag Bundle, and a change to one records Claude Tag Activity Feed events. Reads need an Enterprise Admin API key with `read:claude_tag`, while changes need `write:claude_tag`. All five actions come from the Bundle endpoints of the Claude Tag API, a beta that is restricted to Claude Enterprise organizations.